Jonas, a developer at a small consultancy, wrote a loop that ties each of his organization's Workspaces to a client's profile. Before running it, he needs to know which Workspaces can't take the change, so the loop can skip them.

The loop uses `user_profile_id` in the Claude API's Update Workspace endpoint (`POST /v1/organizations/workspaces/{workspace_id}`, beta organization API), which attaches a user profile that all inference requests through the Workspace must then name. Two kinds of Workspace are excluded from the start. The default Workspace can't have a user profile at all. A Workspace that has an External Key, meaning a customer-managed encryption key configuration, can't take a `user_profile_id` if that key isn't bound to the same user profile.

Jonas filters out both cases. He also skips Workspaces that already have a different profile, since a `user_profile_id` can't be replaced or removed once set.